**Code review: cleanup script that archives a federation issuer**

A teammate submitted this step for retiring a federation issuer, the Claude API's record of a trusted external OIDC identity provider:

```bash
curl https://api.anthropic.com/v1/organizations/federation_issuers/$FEDERATION_ISSUER_ID/archive \
    -X POST \
    -H 'Content-Length: 0' \
    -H 'anthropic-version: 2026-10-21' \
    -H "Authorization: Bearer $ANTHROPIC_API_KEY"
```

**Request shape: approved.** An empty POST with `Content-Length: 0` is a correct way to call Archive Federation Issuer, and the issuer's ID sits in the path where it belongs.

**Credential: change needed.** The pull request description says `ANTHROPIC_API_KEY` will hold our Admin API key. This endpoint does not accept Admin API keys. The bearer value must be an OAuth access token scoped to `org:admin`, which comes from `ant auth login --scope org:admin` or from a workload identity federation rule.

**Repeat runs: simplify.** The description proposes tracking which issuers were already archived so the call is never sent twice. That bookkeeping is unnecessary because archiving is idempotent. Re-archiving hands back the issuer with the `archived_at` value it had originally, so rerunning the script leaves that timestamp as it was.

**Error handling: extend.** Logging only the status code drops useful detail. In addition to the general HTTP errors, the endpoint can respond with 403 and the code `sandbox_egress_restricted`, found at `error.details.error_code` in the response body, so log that field too. A 400 deserves its own message, as the endpoint returns 400 when a non-archived federation rule still references the issuer.